**Coding versus paying in the ap-processor skill**

The ap-processor skill in Anthropic's Small Business plugin separates the steps of handling a bill. Coding assigns a cost to an account or job, staging enters it in the books as a payable, and paying moves money. The skill treats approval to code and file bills and approval to pay them as two decisions: an owner who agreed to file bills has not agreed to move USD 22,000. Claude is told to stage bills as unpaid, report separately which are due or discountable that week, and ask whether to build the payment run. According to the skill, getting this wrong once ends the trust relationship on which the rest of the plugin's usefulness depends.

Three kinds of item compare as follows.

| Item | What the skill tells Claude to do | What it warns against |
|---|---|---|
| Recurring bill | Code it automatically, include it in the payment proposal, flag any change in amount | Auto-paying it because vendor and account match last month |
| Ramp or Expensify card charge | Code it, keep it in a bucket apart from the bill inbox, say so in the summary | Staging it as a payable |
| Cost with an unknown split among jobs | Code it all to the most likely job, flag it as unsplit, ask the owner | Splitting it evenly |

The reasons differ. Recurrence shows the account code but not whether the amount is right, and rate increases the owner often never agreed to slip through auto-approved runs. A card charge is already paid, so staging it invents a liability and sets up a double payment. An even split, such as USD 1,133 to each of three jobs from a USD 3,400 supply invoice, looks like a real allocation three months later and never gets fixed, whereas a flagged single coding does.